A general counsel named Arjun notices that the contract reviews he gets back send too many minor points up to him, and he wonders whether he has to live with it. The closing note of the cold-start-interview skill, in the legal-builder-hub plugin of Anthropic's anthropics/claude-for-legal repository, says that the practice profile (the saved record of how the user practices) gets better with use of the plugins. When a skill's output feels off, that is usually a position to tune, and the note says the output will tell the user which one.

Arjun can state the change in plain words, along the lines of "change my escalation threshold to Y" or "update my playbook to prefer X", and the relevant skill will write it. He can also run `/legal-builder-hub:cold-start-interview --redo <section>` to re-interview one part, or edit the config file directly.